**`vcs_connections` (Compliance API settings update)**

`vcs_connections` tracks changes to an organization's version control system (VCS) connections. It appears in the `updates` array of a `ClaudeOrganizationSettingsUpdated` activity from `GET /v1/compliance/activities`. The `current_value` and `previous_value` fields are arrays of objects, or null. Every object has a `type`, for which `"github"` is the only listed value, and a string `org_name`. The string `org_id` and the string map `metadata` are optional and nullable.

```json
{
  "type": "vcs_connections",
  "current_value": [{"type": "github", "org_name": "example-org"}],
  "previous_value": []
}
```